Three limits apply when you cut Anthropic off from your encryption key on Claude Platform. Stored data is not erased, reads that already took place are not reversed, and a small set of records was never under the key in the first place. What you do get is a loss of decryption: Anthropic can no longer decrypt the protected data within about an hour of the key being disabled. This is the effect of revoking or disabling a customer-managed key, or CMEK, which you keep in AWS KMS, Google Cloud KMS or Azure Key Vault.